Kenji built an approval step for an automation on the Agent SDK. After he edited it, his telemetry began labeling decisions as automatic, although he had changed no settings or rules.

The label can point to a broken approval step. Claude Code's OpenTelemetry event `claude_code.tool_decision` records each tool permission decision, and its `source` attribute says where the decision came from. The value `"config"` usually means the call was decided without prompting, for example by a rule or the permission mode. Claude Code also reports `"config"` when the permission prompt request itself fails.

That request fails, for example, when the Agent SDK's `canUseTool` callback or the `--permission-prompt-tool` tool returns an invalid result, or when the input stream closes while the request is pending. Kenji should check what his `canUseTool` callback now returns, and whether his input stream stays open until it answers.